The `system` and `developer` roles can appear anywhere in an OpenAI API chat, but the Claude API's OpenAI SDK compatibility layer hoists them, meaning it lifts them out of their positions. It joins them with a single newline (`\n`) and supplies the result as the top-level `system` field, ahead of every message. Their `content` is fully supported but hoisted, and `name` is ignored.

```python
messages=[
    {"role": "system", "content": "You are a helpful assistant."},
    {"role": "user", "content": "Who are you?"},
    {"role": "developer", "content": "Reply in French."},
]
```

This Python list produces the `system` value `You are a helpful assistant.\nReply in French.`